`tool_choice`-style settings and sampling parameters are both restricted on Claude Sonnet 5.6. For tool choice, a Messages API request uses only `auto` or `none`. Where code relied on `any` or `tool`, it needs an alternative to forced tool use. For sampling, the request omits three parameters altogether: `temperature`, `top_p` and `top_k`. A request to `claude-sonnet-5-6` that breaks either of these rules can return a 400 error.